What format carries MCP traffic?

Calling a tool, listing available resources and announcing a system event are different jobs, yet a client and server in the Model Context Protocol (MCP) handle them all in the same format. Each job has a message type dedicated to it, and whichever type is used, the message itself is written as JSON. No part of the conversation between an MCP client and an MCP server happens outside these JSON messages.